**What is the Twelve Data listing in the Claude marketplace?**

Twelve Data is a connector in the Claude marketplace that gives Claude access to global financial market data. Its listing describes the access as coming "through a single, AI-powered interface." The data falls into three broad groups: real-time prices, 100+ technical indicators, and fundamentals, which are company-level data such as income statements and balance sheets. The asset types named in the listing's summary are stocks, forex (currency pairs), crypto and ETFs (exchange-traded funds). The marketplace page for Twelve Data carries an "Add to Claude" button.